**Q: How do I word a prompt so the report Claude makes looks fit for an exec meeting?**

Ask for the design explicitly. In Claude.ai, use a phrase like "professional design" or "sophisticated formatting," and say that you want visual hierarchy, strategic color accents and proper whitespace. You can be more specific and name the typography, the spacing and the chart format, and you can tell Claude to drop its default styles. For example:

> Create this as a professional document with clean serif fonts, tight spacing, proper text hierarchy, and embedded PNG charts that integrate into the layout instead of looking pasted in. Use proper business style. Opt out of using your default styles.

Add these instructions to the same message that lists the data and metrics for the report.